# The December 2026 removal of Claude Sonnet 4.6 from the Claude apps and Claude Code

In December 2026, Anthropic took Claude Sonnet 4.6 out of the model selector in Claude and out of the model list in Claude Code for some plans. The model selector is the control in the Claude apps where a person chooses which model answers, and the model list is the menu of models that Claude Code offers in a session. Anthropic recommends Claude Sonnet 5.5 as the replacement.

The Claude apps changed first. As of December 8, 2026, Sonnet 4.6 could no longer be selected in chat or in Claude Cowork on the Free, Pro, Max, and Ultra plans. That removal included Claude Desktop and Claude Mobile, so opening a different app on the same plan does not bring the option back.

Claude Code followed on December 17, 2026. From that date Sonnet 4.6 no longer appeared in the Claude Code model list on the Pro, Max, and Ultra plans. The two sets of plans are not identical: the chat and Cowork removal names four plans, Free among them, while the Claude Code removal names three.

The change was limited to those plans and products. Sonnet 4.6 is still available on Team and Enterprise plans, including in Claude Code, and Claude Platform (the API) was not affected either. A developer whose application calls Sonnet 4.6 through the API and who also chats with Claude on a Pro plan therefore lost the model in the chat selector on December 8, 2026, but can still use it through Claude Platform.